A consulting firm's finance controller keeps a spreadsheet in which staff note which project they used Claude Desktop for. He asks IT whether the app can carry such labels itself.

Usage tags fit this need. Claude Desktop v18.57950.1 (2026-12-08), an entry that also covers 18.57950.0, added the beta MDM (device management) key `usageTags`, of type `object[]`. Each object has a `name` string, a `values` list of strings, and a `required` boolean. In JSON configuration, for non-MDM users or Bootstrap, the list sits under `otlp`:

```json
{
  "otlp": {
    "usageTags": [
      {
        "name": "project",
        "values": ["harbor", "atlas"],
        "required": true
      }
    ]
  }
}
```

The key was still beta in v20.24353.0 (2027-01-05), which raised the limit from 16 tags to 64. With more than 16 tags, older versions offer no tags and can block WSL sessions.